Suppose a research agent in Claude Managed Agents (beta) should split its reading across two helper agents. A developer might try listing the helpers as entries in `tools[]`, or passing them when calling `sessions.create()`. Neither is where the list of delegates, called the roster, belongs. The roster is a property of the coordinating agent, so the agent gets updated and the session is then started with a reference to it. The top-level agent field that carries this list is `multiagent`.